**"Simple Plugin Command" example (`commands/analyze.md`)**

"Simple Plugin Command" is the first example in the plugin-dev command-development skill from Anthropic's claude-plugins-official repository. It is a single-purpose Claude Code slash command that pairs a file reference with script execution. `$1` is the first argument, `@$1` references that file, and the `!` line runs a bundled script inline, with `${CLAUDE_PLUGIN_ROOT}` keeping the path portable.

```markdown
---
description: Analyze code quality using plugin tools
argument-hint: [file-path]
allowed-tools: Bash(node:*), Read
---

Analyze @$1 using plugin's quality checker:

!`node ${CLAUDE_PLUGIN_ROOT}/scripts/quality-check.js $1`
```